Anthropic's collaboration with NVIDIA on agent security, described on September 28, 2026, rests on a shift Anthropic sees in how companies use AI. Companies are moving from asking AI questions to deploying agents that handle complex work across business units, use proprietary data and take actions on behalf of users. Anthropic adds that agents find more uses and get more access as models improve. In its words, "The more access an agent has, the more its company needs to control and check what it does."